Admin API access to Claude Academy enrollments is generally available on Claude Enterprise plans, for eligible organizations. Anthropic's Claude changelog lists the feature under the product Claude, the account type Enterprise, and the department "IT and admins." It lets those organizations read current members' enrollments, status, and completion dates for courses that count toward the organization.